`shared/absent-is-not-zero.md` is a shared file in the Claude for Manufacturing plugin that the bid/no-bid reference of the `customer-inquiry-intake` skill cites, using the relative path `../../../shared/absent-is-not-zero.md`. The citation backs the rule that a recommendation must name what it could not check. According to the reference, a recommendation that omits this is the failure the rule exists to prevent, because it is confident in exactly the shape of a recommendation that checked everything.